A stoplight risk assessment, key citations, and legal analysis specific to the jurisdiction all appear in an editable clearance memorandum that comes with each trademark search. Alongside that memorandum, the search produces a ranked retrieval set carrying conflict scores. Haloo states in its Claude marketplace listing that both are generated by every search run through Haloo Trademark Clearance.